Risk Assessment and Assumption Analysis (Skill 2) in Anthropic's bio-research plugin lists three warning signs that lie in how a scientist behaves while planning. One is rationalizing why high-risk assumptions will "probably work out." Another is planning to "start with the easy stuff" while avoiding risk tests. The third is an inability to articulate clear go/no-go criteria, the results that would mean continuing versus pivoting or stopping.